To test one prompt against many inputs, a developer needs fixed instructions plus a slot that changes from one test case to the next. With questions such as "How do I make oatmeal?" and "How far away is the Moon?" in the eval dataset, each one is interpolated into that slot before being sent to Claude. In Python, an f-string with a `{question}` placeholder serves as this prompt template:

```python
prompt = f"""
Please answer the user's question:

{question}
"""
```